Does the application do anything with Claude's words before the answer is complete? That question decides how to consume a Messages API stream through an Anthropic SDK. If it does, the code processes text on arrival, which in Python means iterating over `stream.text_stream`. If it doesn't, event handling can be skipped: the SDK streams behind the scenes and delivers a single finished `Message`, which Python code obtains from `stream.get_final_message()`.

```python
client = anthropic.Anthropic()

with client.messages.stream(
    max_tokens=1024,
    messages=[{"role": "user", "content": "Hello"}],
    model="claude-opus-5-6",
) as stream:
    message = stream.get_final_message()  # whole reply, no event handling
```